**Q: So once I choose "Suggest patches" in the Claude Security plugin for Claude Code, it commits the fixes and opens a pull request for me, correct?**

No. "Suggest patches," the job that turns a report's findings into patch files, does not apply, commit or push anything. Nothing is applied for you; the patch files wait until you decide what to do with them. If you want a patch applied or turned into a pull request, ask for that, and Claude does it as a separate request that you can watch.